The `edit` tool of the `agent_toolset_20260401` toolset in Anthropic's beta Managed Agents API performs a string replacement in a named file. `file_path` gives the file to edit, `old_string` the substring to find, and `new_string` the replacement text. By default `old_string` must occur exactly once. Setting the optional boolean `replace_all` to true replaces every occurrence instead of requiring a unique match.

```json
{
  "file_path": "main.go",
  "old_string": "oldName",
  "new_string": "newName"
}
```